**Someone mentioned a Claude Code command that hunts for the work with the biggest financial payoff. What's it called, and why can't I see it?**

The command is `/big-bets [area or idea]`. It starts a cloud session to find the work that could make or save you the most money. The argument is optional, so you can run it bare or name an area or idea.

There are two likely reasons that it's missing. It requires Claude Code v2.1.354 or later, so check your version. It is also rolling out gradually, which means an up-to-date install may still lack it. Type `/` and see whether your menu lists `/big-bets`.